# Four misconceptions about Managed Agents deployments

A scheduled deployment is the Claude Managed Agents feature (in beta) that starts an agent session from a cron schedule. These beliefs about it are wrong.

**"The SDK needs the beta header passed by hand."** It does not. Calls under `client.beta.deployments.*` and `client.beta.deployment_runs.*` attach the header themselves. The manual step belongs to raw HTTP, where the request has to include `anthropic-beta: managed-agents-2026-04-01`.

**"A deployment accepts exactly the initial events that a session accepts."** There is one difference. The `initial_events` list, which starts each run, takes `system.message` on a deployment. The `initial_events` list of a session does not take that type.

**"If the Console form doesn't show an option, the platform doesn't support it."** Memory stores on self-hosted environments are the counterexample. The Console deployment form omits them, yet a deployment that targets a self-hosted environment can attach `memory_store` resources through the API or an SDK, as long as the environment uses an SDK worker. The actual limit lies elsewhere: `file` and `github_repository` resources need a cloud environment.

**"Every unattended run should begin with an outcome."** A `user.define_outcome` event comes with a rubric, and a grader scores the run's artifact. Some runs leave nothing to score. An agent that files, escalates or closes tickets changes records in an outside system and produces no artifact, so it begins with `user.message`. The same choice applies to a conversational run and to any run without checkable output.